Lena manages a rollout in which her company connects its own cloud bucket to Claude. The project ticket should close once the bucket has been checked and switched on, but her automation closes it as soon as the bucket is registered.

She is listening for the wrong event in the Claude API's Compliance API activity feed. External Storage is a bucket an organization owns and has registered, and `org_external_storage_created` marks that registration. The event she needs is `org_external_storage_activated`, which records that an organization activated its External Storage after the storage passed verification.

```http
GET /v1/compliance/activities?activity_types[]=org_external_storage_activated
```

Her job compares the `external_storage_id` on each result with the ID noted at registration and closes the ticket on a match. The `actor` field on the same activity goes into the closing comment.